**Our Google Cloud project isn't part of any Google Workspace organization. Can we still use the in-app Google sign-in in Claude Desktop on 3P, and is there a catch?**

You can, but the OAuth consent screen must use the **External** user type, and that comes with extra work. The sign-in to Google Cloud's Agent Platform (formerly Vertex AI) requests the scope `https://www.googleapis.com/auth/cloud-platform`, so Google classifies your app as one that uses a sensitive scope. Publishing it to anyone beyond your test users therefore requires passing Google's OAuth verification process. Projects inside a Workspace organization avoid this by choosing **Internal**, which needs no Google verification and is the strongly recommended type for enterprise deployments.